`get_case_summary`, `get_case_pdf`, `get_case_passages` and `get_case_details` are four tools of the Descrybe Connector, part of the Descrybe Legal Engine plugin in the Claude marketplace. The plugin's listing says the connector can retrieve summaries, case PDFs and focused opinion passages. These retrieval abilities are among the legal research tools that the connector gives Claude for working with U.S. primary law.